Why did the backups never run? A crime novelist's research assistant, built on Claude Sonnet 5.6, lists alternate models for declined requests. A refusal still reached the writer, and the logs show no error at all.

The assistant's tool runner uses a message thread, a Messages API beta (header `message-threads-2026-08-12`) that holds the conversation on the server. On a Claude Sonnet 5.6 or Claude Opus 5.6 thread, the Claude API might skip the models named in server-side `fallbacks` without raising an error, and return the response with `stop_reason: "refusal"`.

To have the fallback models tried, send the full conversation with no `thread` field: all `messages`, plus `system`, `tools` and `fallbacks`. Where a tool runner manages the loop and uses a thread, as it does here, turn the thread off.